**Shell commands that Claude Code stops or warns about**

Claude Code can object to the text of a shell command that Claude has written. Four such cases share a remedy, which is to rewrite the command, although each needs a different rewrite.

The first case involves characters that cannot be seen. A command that contains U+FEFF, the byte order mark, or U+180E, the Mongolian vowel separator, is not executed. The message reads `command contains the invisible character U+FEFF (byte order mark) or U+180E (Mongolian vowel separator), and was not run`.

A second case is about expansion. Variables and substitutions can make a command grow beyond the amount of text that the permission check reads. Claude Code then reports `This command's variables and substitutions expand to more text than the permission check reads, so it was not run`. Ask Claude for a version with fewer variables and substitutions, or with shorter ones.

In the third case a file name collides with a command option. The message is `not run: a file here has the name of this option`, and it includes a fix. Rerun the command with that fix applied, for example by writing `./*` where the command had `*`.

The last case is specific to Git Bash. The warning `curl in Git Bash can garble the non-ASCII characters` appears in connection with non-ASCII text given to `curl`. Ask Claude to send that text into `curl` through a pipe from `echo`.

In the first three cases the message states that the command was not run, so the work it was meant to do still has to be done.